Finding out why a video canvas subscription failed means inspecting the reason value that the Zoom Video SDK passes to the delegate. The Windows rendering example in the Zoom plugin (`anthropics/knowledge-work-plugins`) branches on values such as `ZoomVideoSDKSubscribeFailReason_HasSubscribe1080POr720P`, `ZoomVideoSDKSubscribeFailReason_HasSubscribeExceededLimit` and `ZoomVideoSDKSubscribeFailReason_TooFrequentCall`, printing a message for each. The reason arrives together with the user and a handle in the callback `onVideoCanvasSubscribeFail`.

```cpp
void onVideoCanvasSubscribeFail(ZoomVideoSDKSubscribeFailReason reason,
                                 IZoomVideoSDKUser* user, void* handle) override {
    switch (reason) {
        case ZoomVideoSDKSubscribeFailReason_HasSubscribeExceededLimit:
            std::cout << "Subscription limit exceeded" << std::endl;
            break;
    }
}
```